Learning that continues over time, together with ethical development, makes up a journey in the view of one Claude Academy course for students. The fifth lesson of that course lists the idea as a key takeaway. The name given to this journey is AI Fluency, and the course that frames it this way is AI Fluency for Students.